**Change**, at the end of the Verification Portal's **Enterprise Frontier Safeguards** page, is the control to click when a linked organization doesn't process protected health information (PHI) yet has no access to EFS, a beta on Claude Platform. Click it and answer the PHI question. If **Change** or the question is missing, ask your account team. A company with a Business Associate Agreement (BAA) and Legacy Zero Data Retention should read Anthropic's BAA guidance for EFS first, because its current organization might already hold PHI.